**Q: When ten alerts hit our channels at once, what is the oncall-kit's Claude supposed to post? And can it run the fix?**

One diagnosis, and no. Routine 2 in Anthropic's oncall-kit (`templates/routines.md`) is the alert-watch prompt that a human pastes into the channel:

```
@Claude watch {{#alerts-channel-1}} and {{#alerts-channel-2}}. When a new
alert lands, run the triage skill from the repo and post the diagnosis in
its thread — correlate across channels first, per the skill. If several
alerts land together or relate to an open incident, triage them as one
batch per the skill: one diagnosis naming every alert it accounts for,
never one post per alert. Propose fixes only — never execute anything.
```

Under this prompt, Claude correlates across channels first, then triages. Alerts that arrive together or relate to an open incident form a single batch, and the one diagnosis names every alert it explains. Fixes are proposals only; a human decides what to do.